The admin controls that Anthropic announced for Claude business plans on August 20, 2025 numbered four: self-serve seat management, granular spend controls, usage analytics and managed policy settings. The first handles buying and allocating seats, and the second sets spending limits. Usage analytics reports on Claude Code, Anthropic's coding agent, and managed policy settings enforce settings across all Claude Code users.